Two bug reports for a stock-backtesting assistant show the same message, `each tool_use must have a single result`, and the developer hopes that one patch will cover both.

It won't. This 400 error from the Claude Messages API means that two results for one async tool call have no response from Claude between them, and the older result decides the fix.

In the first report, the older one is final, so drop the newer one: a call accepts nothing after its final result. In the second, the older one is a progress update ("2019 done") and the newer has `status: "completed"`. Merge them into one block with both outputs and the newer `status`:

```json
{"type": "tool_result", "tool_use_id": "<id of the call>", "status": "completed", "content": [{"type": "text", "text": "2019 done. Backtest finished."}]}
```

Different rules apply when the older one is the call's first running result.